`admin_api_key_actor` is the `actor.type` that the Claude Compliance API Activity Feed assigns when an organization admin manages users, invites, workspaces or API keys with an Admin API key. Its fields are `admin_api_key_id`, `ip_address` and `user_agent`. It does not cover every use of such a key. Calls to the Compliance API are labeled `api_actor` whether they use an Admin API key or a Compliance Access Key. That type, with `api_key_id`, `ip_address` and `user_agent`, marks requests to the Claude API or Compliance API made with a customer-issued key.